`response.content`, appended whole as an assistant message, links the turns of a Python SDK conversation that uses the Claude API's advisor tool (beta). It includes any `advisor_tool_result` blocks. Here `claude-sonnet-5` is the executor that does the task and `claude-opus-5-6` is the advisor it can consult. The second call repeats the arguments of the first.

```python
client = anthropic.Anthropic()

tools = [{"type": "advisor_20260301", "name": "advisor", "model": "claude-opus-5-6"}]
messages = [{"role": "user", "content": "Write a job scheduler in Rust."}]

response = client.beta.messages.create(
    model="claude-sonnet-5",
    max_tokens=16000,
    betas=["advisor-tool-2026-03-01"],
    tools=tools,
    messages=messages,
)

messages.append({"role": "assistant", "content": response.content})
messages.append({"role": "user", "content": "Now add retries."})

response = client.beta.messages.create(
    model="claude-sonnet-5",
    max_tokens=16000,
    betas=["advisor-tool-2026-03-01"],
    tools=tools,
    messages=messages,
)
```